API is the account type that Anthropic attached to its November 10, 2026 announcement about Claude Code on Google Cloud. The label appeared on the changelog entry next to a department label, Engineering. The feature filed under that API account type was fast mode in Claude Code, supported on Google Cloud with Claude Fable 5.2.